Priya runs releases for a small software team. She wants her build script to post a note in the team's Zoom channel, and she wants the note to appear under her own name.

The `build-zoom-team-chat-app` skill, part of the partner-built Zoom plugin in Anthropic's knowledge-work-plugins repository, shows how to do this with the Zoom Team Chat API. That API sends messages as the authenticated user. The script first obtains an access token through OAuth, then posts a JSON body containing `message` and `to_channel`, the channel ID:

```javascript
const accessToken = await getOAuthToken(); // See examples/oauth-setup.md

const response = await fetch('https://api.zoom.us/v2/chat/users/me/messages', {
  method: 'POST',
  headers: {
    'Authorization': `Bearer ${accessToken}`,
    'Content-Type': 'application/json'
  },
  body: JSON.stringify({
    message: 'Hello from CI/CD pipeline!',
    to_channel: 'CHANNEL_ID'
  })
});

const data = await response.json();
// { "id": "msg_abc123", "date_time": "2024-01-15T10:30:00Z" }
```

In the skill's sample response, Zoom returns the message `id` and a `date_time`.